**Q: We have two schedules on self-hosted Claude Managed Agents that no longer produce sessions. One shows as archived, and the other still says active, which confuses me. How do I handle each?**

Begin by checking the runs of each scheduled deployment for an error, and then let its state decide the fix.

For the archived one, look at its agent. The server archives a scheduled deployment when the agent behind it is archived. Create another scheduled deployment that uses an active agent.

The active state doesn't mean that things are working. An active scheduled deployment keeps following its schedule, yet each run fails for as long as the underlying problem remains. Fix the error that its runs report.